An arithmetic question makes a compact test of streamed tool use in Python. Offer Claude one tool, `calculate_sum` (defined beforehand with the `@beta_tool` decorator), ask for 15 + 27, and print what comes back. The pieces are the beta tool runner from `client.beta.messages.tool_runner` with `stream=True`, a loop over each turn's stream, and a closing `runner.until_done()` call after that loop.

```python
runner = client.beta.messages.tool_runner(
    model="claude-opus-5-6",
    max_tokens=1024,
    tools=[calculate_sum],
    messages=[{"role": "user", "content": "What is 15 + 27?"}],
    stream=True,
)
for message_stream in runner:
    for event in message_stream:
        print("event:", event)
    print("message:", message_stream.get_final_message())
print(runner.until_done())
```